**`json.loads` on tool results in Programmatic Tool Calling**

`json.loads` is how Claude's Python code parsed each tool result in the Claude Cookbook's Programmatic Tool Calling (PTC) example for the Claude API, published November 24, 2025. With PTC, tools are called from code in the code execution environment. There, `claude-sonnet-4-6` parsed every `get_custom_budget` result stored in `budget_results` before reading the `travel_budget` field:

```python
for i, emp_id in enumerate(exceeded_ids):
    budget_info = json.loads(budget_results[i])
    actual_budget = budget_info['travel_budget']
```